**Sharing a credential with the team without revealing it**

A team lead wants every engineer to run agents against a service without handing the raw key around. Claude Managed Agents (beta) supports this arrangement: once stored, a secret is write-only, and colleagues see just metadata. They can still attach it to their sessions, and they can create stores of their own, provided they hold developer+ role in the same API workspace. Keep in mind that this access extends to every such member. The mechanism is the workspace-scoped vault.